**`ttlSecondsAfterFinished` for on-demand runner Jobs**

`ttlSecondsAfterFinished`, set on a Kubernetes Job, is one way to remove the workload behind a Claude Code on-demand runner when that runner exits. The workload is whatever the `spawn-runner` hook submitted to your platform, and it should be removed at runner exit. For a VM, the start script can delete the VM afterwards. On-demand runners belong to self-hosted environments, in public beta on Team and Enterprise plans.